Convinced she has mistyped a URL, a developer at a language-school booking site keeps getting "not found" from a check she set up last week. Nothing may be wrong. The Access Transparency transparency log (beta) is created only when Anthropic records the organization's first Access Transparency event after enablement. Before that, every transparency log endpoint answers `404`, and `axt-verify`, Anthropic's open-source verifier, ends with exit status `3`, meaning the run could not complete.

To decide whether to keep waiting, she looks at the Compliance API's Activity Feed. If it shows no Access Transparency event, the `404` responses are expected. If it first showed one more than a few days ago and the endpoints still return `404`, she escalates. That applies whether or not the event carries a `transparency_log_leaf_index`.